**Azure-hosted Microsoft Foundry deployments and Office add-in data**

A Microsoft Foundry deployment hosted on Azure keeps the processing of prompts and completions from Claude's Office add-ins on Azure infrastructure, with Anthropic doing the processing. Anthropic stores retained content there as well, and retained content includes content that Anthropic's safety systems flag for Anthropic to review. Operational data that contains no prompts or completions is handled differently and is stored on Anthropic's systems outside Azure. Safety classifier scores, identifiers, and usage and billing data are examples of it.